Eighteen tools let Claude work with Sequence billing and revenue data. Seventeen of them are "get" or "list" tools, such as `getInvoice` and `listCustomers`, and they cover customers, invoices, billing schedules, products, prices, credit notes and revenue. The one exception to that naming pattern is `whoami`. This tool set belongs to the Sequence connector for Claude, and its marketplace listing notes that more tools are coming soon.